Selecting a named AWS profile for the beta Claude Platform on AWS client is done with `Auth::Profile` in Rust, `AwsClientOptions.AwsProfile` in C#, `.awsProfile()` in Java, `AWSProfile` in Go, and `awsProfile` in TypeScript and PHP. Passing an API key instead uses `Auth::ApiKey` in Rust, `AwsClientOptions.ApiKey` in C#, `.apiKey()` in Java, `APIKey` in Go, and `apiKey` in TypeScript and PHP. In Python, the profile option is written `aws_profile` and the key option is written `api_key`.